**Worked example: diagnosing a stalled go-live**

Suppose an enterprise agent has finished testing, yet go-live keeps slipping. Three stakeholders each hold part of the go/no-go decision, nobody has been named as owner, no rollback trigger is written, and the staff have had no training. Anthropic's forward deployed engineering (FDE) playbook, described in Abby Sticha's December 7, 2026 article "How Anthropic's engineers turn ideas into AI agents," helps sort out the problem.

**Diagnosis.** The case shows both failure modes that the playbook calls still common at go-live (Phase 4). The split decision is "no single decision owner," in which go/no-go stalls with no one able to make the call. The remaining gaps are "operations are not ready," meaning that there is no named owner, rollback trigger, or trained team. If the setting were regulated, the governance documents might also fail to reflect the new process.

The playbook's recommendations address each operational gap.

**Missing owner.** An owner should be named before the agent goes live, usually the use case's tech lead along with the SME (subject matter expert) lead. By keeping the runbooks, eval suite, prompts, and rollback procedure current, the owner makes it possible for people outside the original build team to run and change the agent.

**Missing rollback trigger.** The trigger should be specific enough for whoever is on call to act on without a meeting. The cutover should also be planned before go-live, and the plan should cover cases already in flight.

**Untrained team.** The people who will work with the agent need to learn what it does and does not do, how to escalate, and how to override it. An override should be presented to them as expected, and not as a sign that something has gone wrong.